The "Next steps for your accountant" checklist closes the tax-season-organizer skill's worked example for tax year 2024, in Anthropic's Small Business plugin. It asks the accountant to collect missing IRS W-9 forms from Northwind Design and Bob Nguyen, confirm corporation exemptions for Apex Web Solutions and Spark Digital Inc., and confirm 1099-K overlap handling for the PayPal-paid contractors Jenna Torres and Northwind Design. Its last two items are filing the 1099-NECs and filing the 1096 transmittal with the IRS, each by January 31, 2025.